At least half of all code commits are returned for falling short of the quality bar before any senior engineer looks at them. Claude does this first screening, and it covers every commit, at a bank where commit and pull request volume has grown roughly tenfold. The practice is in place at Capitec, one of South Africa's largest banks by client volume.